**Editor's corrections to a draft wiki article on Claude Tag read-only mode**

Thanks for the draft. Four sentences need changes before we publish.

**Draft:** "Any organization can manage Claude Tag from code."
**Correction:** Only Claude Enterprise organizations can use the Claude Tag API. Add that the API, read-only mode included, is in beta under the header `experimental-claude-tag-2026-10-21`.

**Draft:** "Read-only mode blocks all manual edits."
**Correction:** Write "most". The mode is an organization setting that makes claude.ai and Slack refuse most manual changes to Claude Tag. It is the right fix when people keep undoing what our scripts or Terraform configuration set through the API, but it has exceptions.

**Draft:** "With the mode on, Claude's access is frozen."
**Correction:** Access comes from Claude Tag Bundles, which let Claude reach things such as repositories. The mode refuses a person who attaches or detaches a Bundle. It allows some other Bundle changes, including edits to what a Bundle holds, so someone can still give Claude wider access. Mention the partial safeguard too: our scripts can compare each Bundle's repositories, plugins, credentials and domains against the values they set, which catches some of these changes and misses others.

**Draft:** "There is nothing to plan for after enabling it."
**Correction:** Replace this with the mode's two limits. The first is the Bundle gap described above. The second is that some refused changes, such as disconnecting a workspace, have no API endpoint either, so an organization owner must turn the mode off to make them.